**Wain Kellum on Canto's open governance questions**

Wain Kellum, CEO of the digital asset management company Canto, named governance, guardrails, and security as the things Canto was still figuring out for its agents built on Claude. He gave this answer in Anthropic's "Voice of the CEO" customer interview. His reasoning had two parts. As agents make real decisions, the company needs to know what guardrails apply and who owns them. Agents that have access to Canto's systems and data are also, in his words, "a new attack surface."